**Q: Clarivate IPOne CompuMark Trademarks plugin: how many tools, and what are they called?**

Nine. The plugin's listing in the Claude marketplace on claude.com gives these tool names:

```
ip-one___trademark-content
ip-one___trademark-count
ip-one___trademark-fulltext
ip-one___trademark-goods
ip-one___trademark-knockout-search
ip-one___trademark-search-field-names
ip-one___trademark-search-field-operators
ip-one___trademark-search-register-office-codes
ip-one___trademark-search
```

Every name starts with the prefix `ip-one___`, which ends in three underscores, and continues with `trademark-`. Four of the names share the stem `trademark-search`: the plain `ip-one___trademark-search` and the three ending in `field-names`, `field-operators`, and `register-office-codes`. A fifth, `ip-one___trademark-knockout-search`, also has "search" in its name. The remaining four end in `content`, `count`, `fulltext`, and `goods`.